Fund health, in the rules of Anthropic's Claude for Financial Advisors plugin, is "the platform's finding about the holdings as they stand." The platform here is a connected third-party system that returns health flags on the funds a portfolio holds. The rules tell Claude to report fund health attributed to that platform and to mark each flag with †. One line beneath must say that the platform flagged it and that it is not a recommendation.